`/add-commerce-flow` extends an agent that already exists by one flow. It belongs to the Claude Code plugin of Claude for commerce, Anthropic's open-source blueprint for shopping and merchant agents.

```
/add-commerce-flow
```

The command does three things for the flow being added: it copies the flow's skill, wires up the tools that the skill calls, and writes the flow's first eval cases.